A moved design system, meaning one transferred from standalone Claude Design (claude.ai/design) to Claude, keeps its files as they were, and Claude can use it right away. Its page in Claude is limited, however: it shows only the overview and the files. Any pages contained in the design system are displayed as code instead of running.